**Spot the bugs: a TypeScript capability table for Claude models**

An application keeps its own lookup table to decide which options to show for each model. The field names are the app's own. Three values below are wrong.

```typescript
const caps = {
  "Claude Haiku 4.5": { context: "200K", maxOutput: "128K", thinking: "adaptive", defaultEffort: null },
  "Claude Haiku 5.5": { context: "1M", maxOutput: "128K", thinking: "adaptive", defaultEffort: "medium" },
  "Claude Fable 5.2": { context: "1M", maxOutput: "128K", thinking: "adaptive", defaultEffort: "medium" },
};
```

**Bug 1.** Claude Haiku 4.5 writes at most 64K tokens on the synchronous Messages API. The 128K figure, paired with a 1M context window, belongs to Claude Fable 5.2, Claude Opus 5.6, Claude Sonnet 5.6 and Claude Haiku 5.5.

**Bug 2.** Thinking on Claude Haiku 4.5 is extended, meaning manual: `thinking.type: "enabled"` with `budget_tokens`. Adaptive thinking, in which the model chooses how much to think under the steer of effort, is what Claude Haiku 5.5 uses, and it is always on for Claude Fable 5.2, Claude Opus 5.6 and Claude Sonnet 5.6.

**Bug 3.** Claude Fable 5.2 defaults to `high` effort on the Claude API. The `medium` default applies to Claude Haiku 5.5, Claude Sonnet 5.6 and Claude Opus 5.6.

The `null` is correct, because Claude Haiku 4.5 does not support effort.

**Missing column.** With the `output-300k-2026-03-24` beta header, the Message Batches API lets Claude Haiku 5.5 and certain Opus and Sonnet versions output up to 300k tokens. Claude Haiku 4.5 does not qualify.

**Upkeep.** The Models API returns limits and capabilities programmatically, which offers a way to check hand-typed rows such as the Claude Haiku 4.5 one.